**Specific entries and wildcards in Claude Code's `availableModels`**

An `availableModels` entry that names a specific model in a family disables that family's wildcard entry within the effective list. A specific entry is either a version prefix or a full model ID, while a wildcard entry is a family name such as `sonnet`. With the list below, Claude Code users can pick only the model IDs that `claude-sonnet-4-5` matches, not every Sonnet model.

```json
{
  "availableModels": ["sonnet", "claude-sonnet-4-5"]
}
```